**Q: I want Claude to look things up in our repos but never change anything. Is there a single switch for that in Claude Desktop on 3P?**

There is: the boolean `readOnly` on the GitHub entry in `managedMcpServers`. With it set, the connector offers only read tools, and the bundled GitHub server registers no write tools at all.

```json
{
  "name": "github",
  "server": "github",
  "clientId": "YOUR_CLIENT_ID",
  "readOnly": true
}
```

This differs from asking people to decline approval prompts, since the write tools are absent from the start. The setting also applies when the entry has no `clientId` and people connect with their GitHub CLI sign-in. In that case it is one of the limits on Claude's access, together with `toolsets` and `toolPolicy`.